A marketing agency keeps client projects in separate workspaces, and its developer needs usage for only two keys and two workspaces. In a Claude Console organization, the legacy Usage and Cost API usage endpoint accepts `api_key_ids[]` and `workspace_ids[]` filters. She repeats each parameter once for every ID:

```bash
curl "https://api.anthropic.com/v1/organizations/usage_report/messages?\
starting_at=2025-01-01T00:00:00Z&\
ending_at=2025-01-08T00:00:00Z&\
api_key_ids[]=apikey_01Rj2N8SVvo6BePZj99NhmiT&\
api_key_ids[]=apikey_01ABC123DEF456GHI789JKL&\
workspace_ids[]=wrkspc_01JwQvzr7rXLA5AGx3HKfFUJ&\
workspace_ids[]=wrkspc_01XYZ789ABC123DEF456MNO&\
bucket_width=1d" \
  -H "anthropic-version: 2026-10-21" \
  -H "x-api-key: $ANTHROPIC_ADMIN_KEY"
```

The `apikey_...` values are API key IDs, which the List API Keys endpoint returns. The `wrkspc_...` values come from the List Workspaces endpoint, or she can look them up in the Claude Console. The request itself needs an Admin API credential; a workspace key will not work.